**So I run `/policy-redraft` from the regulatory-legal plugin and it updates our policy, tidies up the rest of the document and closes out the gap. Have I got that right?**

None of those three things happens. The skill, from Anthropic's claude-for-legal GitHub repository, produces a proposed redraft only.

Applying the redraft to the source policy is the policy owner's action, so the skill leaves that document alone. The gap stays open in the tracker, since gaps close when the redraft is applied and approved. And the skill doesn't rewrite the whole policy: it makes the smallest possible edit that closes the gap, leaving unaffected sections as they are.